**I keep tabbing away from Claude Code and coming back to find it has been sitting there. Sometimes it wants my OK to use a tool, and sometimes it just needs me to type something. Can alerts tell those two cases apart?**

They can, because each case has its own matcher, the value that filters a Notification hook by notification type. The hooks reference of the claude-automation-recommender skill (claude-code-setup plugin) describes both. `permission_prompt` triggers when Claude needs permission for a tool. `idle_prompt` triggers when Claude has been waiting for input for 60+ seconds, so it does not fire the instant that Claude starts waiting. In the skill's example configuration, the permission alert plays a sound with `afplay`, while the idle alert shows a desktop notification through `osascript`.